Owen's Kotlin prototype for a roofing contractor picks storm headlines out of raw JSON with string matching, and it breaks whenever a value is absent. He wants typed objects before letting Claude rely on it.

The Model Context Protocol (MCP) Kotlin weather server tutorial offers a pattern. It models National Weather Service API responses as `@Serializable` data classes, among them `PointsResponse`, `ForecastPeriod`, `AlertsResponse` and `AlertProperties`, and decodes each reply with `.body<T>()`. Single values are nullable and default to `null`, while lists default to `emptyList()`.

```kotlin
@Serializable
data class AlertsResponse(val features: List<AlertFeature> = emptyList())

@Serializable
data class AlertFeature(val properties: AlertProperties)

@Serializable
data class AlertProperties(
    val event: String? = null,
    val areaDesc: String? = null,
    val severity: String? = null,
    val status: String? = null,
    val headline: String? = null,
)
```

Inside an `HttpClient` extension function, Owen decodes a reply like this:

```kotlin
val alerts = this.get("/alerts/active/area/${state.uppercase()}").body<AlertsResponse>()
```

The tutorial's Ktor client installs `ContentNegotiation` with `json(Json { ignoreUnknownKeys = true })`.